Noon in the business owner's own timezone is the default send time Claude picks for a staged HubSpot social post, unless the owner asks for a different one. Whatever time is chosen has to be later than the moment the API call is made, and it is written in ISO 8601 format with a timezone offset. The value goes in the `scheduledAt` field, as described in the HubSpot staging reference of canva-creator, a skill in Anthropic's small-business plugin.